File paths, sizes and hashes, frontmatter like a skill's name and description, and each user's saved choice to let Claude load a skill are stored by Anthropic once a Claude Enterprise owner turns on skills from connectors. The first group forms the connector's cached skill list. The saved choice is the **Always allow** approval, kept with the connector ID, skill name and version. Anthropic's key encrypts both, and the organization's customer-managed encryption key (CMEK) does not.